**Worked example: finding where a Slack workspace's guest policy comes from**

An administrator wants to know which settings level decides `guest_policy`, the setting for what Claude does in a channel while a Slack guest is in it. The `anthropic_beta_claude_tag_slack_workspace` data source in the Anthropic Terraform provider (public beta) reports this. The configuration below looks a workspace up by Slack's identifier and sets `include_inherited` to `true`, so that `settings` holds what applies once the organization's Slack defaults are taken into account.

```hcl
data "anthropic_beta_claude_tag_slack_workspace" "example" {
  find_one_by = {
    slack_workspace_id = "T0123ABCD"
  }
  include_inherited = true
}

output "guest_policy_level" {
  value = data.anthropic_beta_claude_tag_slack_workspace.example.sources.guest_policy
}
```

The output exposes `sources.guest_policy`, a read-only block that names the originating level. Its schema lists six nested attributes: `slack_workspace`, `slack_channel`, `slack_parent_channel`, `slack_grid_channel`, `slack_default` and `default`.

How much detail there is to read depends on the level. There is no identifier to extract from `slack_default` or `default`, since neither defines nested attributes. The channel, parent-channel, grid-channel and workspace levels do carry identifiers.

The deepest nesting belongs to `slack_grid_channel`. It contains a read-only `slack` block that gives Slack's own identifiers for the channel under another workspace. The path `sources.guest_policy.slack_grid_channel.slack.channel_id` leads to the channel's identifier, which starts with `C` or `G`, such as `C0456EFGH`. Beside it, `workspace_id` identifies the workspace the channel is in and starts with `T`, such as `T0123ABCD`.

The entries of `sources.instructions` follow the same pattern: empty `default` and `slack_default` levels, and the same `slack` block under `slack_grid_channel`.